A spreadsheet of Claude API keys, with creation dates and a column labeled "retire someday", is how the developer of an orchard-irrigation planner tracks credentials. She figures that once keys only work from the company's servers, the spreadsheet can go.

IP allowlisting, in beta on Claude Platform, handles half of her concern. It denies covered requests that come from a public IP address outside the organization's list, so it limits where a key works. It places no limit on how long a key works.

A Claude Platform organization has two ways to shorten a credential's life. She can set a short key expiration, or she can move the planner to Workload Identity Federation, which uses short-lived tokens instead of keys. Either step is safer than allowlisting alone, and the allowlist checks federation tokens on covered endpoints just as it checks API keys.